**Readiness checklist for vendors whose end customers apply to Anthropic for ZDR**

This checklist is for Claude Platform vendors whom Anthropic told that their customers (end customers) apply directly for zero data retention (ZDR) on Covered Models. Four prerequisites need to be in place.

**A Legacy ZDR arrangement.** The organization that serves end customers must have one. It is the source of ZDR on this path, and the Platform Zero Data Retention terms stretch it to the Covered Models that they cover. Which customers may use ZDR there depends on Anthropic's approval. If the organization has no such arrangement, ask your account team.

**Approval for Enterprise Frontier Safeguards.** Anthropic must approve your own company for this program. Setting it up isn't required, and you can accept the Platform Zero Data Retention terms before the approval arrives. A company that isn't approved should apply.

**An organization that creates user profiles and enrollment links.** It must meet three conditions:

- It is on the Claude API.
- It is set to **Customer use** in the Verification Portal.
- It doesn't have HIPAA readiness.

In most cases this is the same organization that serves end customers. If none of your organizations fits, the account team is the contact.

**An admin who can accept the terms.** Find out who in your company is able to accept them, and how that person opens the Verification Portal at portal.anthropic.com.